A designer sends an engineer yet another list of small visual corrections and waits for them to be made. She could fix them herself if the work were handed to her.

Andy Fang, co-founder of DoorDash, described that handoff in an "Office Hours with Boris Cherny" conversation. Historically, he said, an engineer had to spend a lot of time getting a design to be pixel perfect. He called it really powerful when engineers instead get the feature into a workable state and pass it to a designer, who then reaches pixel perfect self-sufficiently by making changes directly in code.

Behind this is something Fang said DoorDash has generally found to be true: "the more self-sufficient a team is or an individual is, the faster they can move." He said DoorDash pushes that philosophy when encouraging people to be more AI forward.